A developer who expects a major version bump to force a redesign of Claude API calls will find little to redesign when leaving the 0.x line of the Python SDK. Methods keep their structure, and there is no new pattern to adopt. The release that behaves this way is `anthropic` 1.x, which was intentionally kept close to the final 0.x version.